**Merging a Git worktree branch after Claude Code finishes**

A worktree merge is the final step of parallel work with Claude Code. A Git worktree is a full copy of the project in a separate directory, tied to its own branch. Once the Claude Code instance in that worktree completes its feature, you commit the work and merge the branch into the main branch. The procedure is the same as for any normal Git branch. With `feature_a` and `feature_b`, for instance, each branch is committed and merged back into main.